# Troubleshooting: a Claude Code allow rule for an MCP tool has no effect

**Symptom:** An entry in the `allow` list should pre-approve a tool whose name starts with `mcp__`, yet Claude Code does not treat the call as approved. Check these causes.

**The rule has a specifier.** If you narrowed an MCP allow rule with a specifier, which permission updates refer to as `ruleContent`, the rule now matches nothing. Remove it. When certain calls must be stopped, block them by matching an input parameter.

**The server belongs to a plugin.** Plugin servers use a plugin-scoped name. For `database-tools` shipped in `my-plugin`, the working rule is `mcp__plugin_my-plugin_database-tools__*`.

**Your organization set the connector tool to `ask`.** Once that setting for a claude.ai connector tool reaches Claude Code in your session, allow rules for the tool are ignored. Every call prompts, and switching to `auto` or `bypassPermissions` mode does not remove the prompt. A session in `dontAsk` mode sees a denial instead, and so does a `-p` run where nothing can answer.

**You are in Cowork.** Cowork sessions in the Claude Desktop app execute shell commands with `mcp__workspace__bash` in place of the built-in `Bash` tool, and they have `mcp__workspace__web_fetch` for web fetches. A `Bash` allow rule is never applied to `mcp__workspace__bash`. Deny rules do transfer when they name the whole `Bash` or `WebFetch` tool. If the output reads `Permission to use mcp__workspace__bash has been denied.`, look for a whole-tool `Bash` deny rule, including one in managed settings.